A trade journalist covering hospitals needs a figure showing whether health systems are still only testing AI or have put it into real daily use. She wants a number with a named person behind it.

One comes from Seth Hain, SVP of R&D at Epic, the healthcare technology company whose MyChart product is used by over 195 million patients worldwide. Speaking with Jonathan Dahlberg at Anthropic's "The Briefing: Enterprise Agents," Hain said: "This is moving quickly, with 85% of organizations we work with already using AI in production." The figure is Hain's own claim. It covers the organizations that Epic works with, as of that conversation, and he offered it while describing what he called an immediate opportunity for agentic AI in healthcare.